**Making image removal rarer when it cannot be avoided**

Consider an app that limits user-turn images and trims exactly to the limit. Once full, it edits history each time another image arrives. On Claude models with preserved thinking, Opus 5.5 among them, the Claude API's check means every such edit forfeits the `thinking` that follows. Trimming further below the limit leaves room, so the next removal waits for N more images. Computing the removal deterministically from the append-only history keeps the output stable in between. This design, a cap minus a headroom, lowers the frequency of the loss but does not remove it.